Secret rotation for a Claude Tag Bundle credential, done with an update in the Claude Tag API (beta, Claude Enterprise only), takes effect within about a minute. Claude Tag then uses the new secret for calls to the outside service, and this covers work that is already in progress. The old secret should stay valid at that service for a few minutes before you revoke it.